**`content.split("\n\n")` in the Deepgram notebook**

`content.split("\n\n")` divides Claude's reply at every double newline in the Claude Cookbook's Deepgram notebook (April 10, 2024). The variable `content` is the joined text of the response from `claude-opus-5-5`, obtained with the Anthropic Python SDK. The resulting pieces are stored in `parts`, and a loop prints each one followed by an additional line break, which displays the interview questions.

```python
parts = content.split("\n\n")
for part in parts:
    print(part)
    print("\n")
```